**Should search and fetch share one site list?**

Copying a single list of sites to both web tools skips a distinction that Claude Managed Agents (beta) makes. When filling in the list for searching, ask where the results should come from. When filling in the list for fetching, ask which sites the agent actually needs, and include nothing beyond those. The answers go into two separate `allowed_domains` allowlists, one on the `web_search` tool and the other on the `web_fetch` tool.